A newsletter tool suggests subject lines using a fairly short, fixed prompt on the Claude API. In a report on speed work, the developer is about to list prompt caching as the top win, reasoning that it cut spending sharply and so must have cut waiting too.

Cost and latency do not have to move together. The time a cache read saves grows with the amount of prompt that is cached, and on a short prompt it can be too small to measure even when the cost saving is large.

The test is timing with and without caching. If the seconds stay the same, caching is not a latency lever for this workload and should not be reported as one. Keeping it may still be sensible, but that becomes a cost decision alone, and the speed work should move on to other changes.